Some parts of a Java backend can wait for Claude's answer before moving on, while other parts need to work asynchronously. One library covers both cases: the Anthropic Java SDK, which offers synchronous as well as asynchronous operations against the Claude API. Creating a request with it means using a builder, an object that collects settings through chained method calls until `build()` produces the finished value. `MessageCreateParams.builder()` is one such starting point.